**Which scope a Claude Tag API call needs**

The HTTP method of a call decides the permission it needs in the Claude Tag API (beta, Claude Enterprise organizations only). A script that only issues `GET` requests needs an Enterprise Admin API key with `read:claude_tag`. A script that sends `POST` or `DELETE` requests needs `write:claude_tag`. When one script does both kinds of work, its key needs the two scopes together. Nothing can substitute for them, since no third scope grants access to these endpoints.